# How far back local Cowork sessions go in a HIPAA-enabled organization

Rosa administers a Claude Enterprise organization that has enabled HIPAA and shows Chat and Cowork as separate options. She planned to collect Cowork sessions from staff computers once a quarter, but her first pull returned only recent weeks.

The result matches how the Compliance API works. In organizations that have enabled HIPAA and turned on the Compliance API, Anthropic captures Cowork sessions that run on members' computers so that the organization can retrieve them through the Compliance API. Both conditions matter: HIPAA enabled and the Compliance API turned on.

The Compliance API returns sessions from the most recent 30 days. If the organization's retention period is shorter than 30 days, it returns sessions from that period instead. A quarterly pull would miss older sessions, so Rosa should retrieve them at least every 30 days, or more often if her retention period is shorter.